**Fields filled in when a request leaves them out**

A Create Environment request on the Claude API (beta, `POST /v1/environments`) can omit key-value pairs and a visibility setting and still get values for both. The reference example does this: it returns `{}` for `metadata` and `"organization"`, meaning visible to all accounts, for `scope`, whose default depends on the type of organization. Its creation and last-update times, `created_at` and `updated_at`, both read `2026-03-15T10:00:00Z`, and the unarchived state appears as `null` in `archived_at`.